Read access to role-based access control (RBAC) groups shows up in the Claude Compliance API feed at `GET /v1/compliance/activities`, alongside changes to those groups. If an admin looks at who belongs to one group, the entry carries that group's `group_id` and has the type `group_member_list_viewed`. If an admin looks at the list of groups itself, the entry contains no `group_id`, and its type is `group_list_viewed`.